**Q: If I set `max_items = 0` on `anthropic_beta_tunnel_certificates`, I get an empty list back, right?**

The opposite happens. In the Anthropic Terraform provider, `max_items` is an optional numeric argument on the `anthropic_beta_tunnel_certificates` data source that sets the maximum number of items to fetch. When it is 0, all items are fetched, and the same is true when it is unset. Zero means no limit here.

To cap how many certificates are fetched, give it a positive number. This configuration fetches at most 10 certificates for the tunnel:

```hcl
data "anthropic_beta_tunnel_certificates" "capped" {
  tunnel_id = "tnl_..."
  max_items = 10
}
```